**Our chat UI must show tokens as they arrive, and the tool runner in our Claude SDK doesn't stream per token. Work around it or write the loop?**

Write the loop. A manual agentic loop, where your code calls the Messages API, runs the tools and sends back the results, is the right choice when the SDK tool runner (beta) doesn't expose the control you need. Per-token streaming on an SDK whose runner lacks it is one such case. Two others are a custom transport and request shapes that the SDK cannot build.

Check your SDK first, though. The tool runner supports streaming in general, so the per-token reason applies only to those SDKs whose runner does not offer it.